**Handover memo: the research preview MCP tunnel you now own**

To the engineer taking over our Claude Enterprise MCP tunnel:

You're inheriting an install from the MCP tunnels research preview. It was deployed with Helm chart 2, whose name is `mcp-tunnel`. You can recognize that version by its images: the proxy is `mcp-proxy`, and a tunnel client image is absent by design, so don't report it as missing.

The tunnel keeps working, but its page carries the banner "This is a beta tunnel". That means no in-place upgrade. We have to build a new tunnel next to it, move members to new connectors, and retire this one. Leave the old chart alone in the meantime, since Argo CD and `helm template` do nothing to stop chart 3 from replacing it.

Watch the calendar until then. The old tunnel's server certificate expires after 90 days, so check that renewal on Helm runs. More generally, MCP tunnel credentials in Claude Enterprise come with defined lifetimes and the feature has set maximums. Look up the ones that apply before you schedule the new build.

For the new tunnel, review the certificate rules early. Our CA (certificate authority) has to follow them, and so does the server certificate.

If the old install used a Tunnels API key, ask an Owner or Primary Owner to revoke it before you start and after each later use of such a key. The control is **Manage keys** under **Tunnels API** in **Organization settings > Tunnels**. Helm records that key in its release history Secrets, where it stays recoverable until it's revoked.

Archiving the old tunnel is permanent, so it comes near the end, after the old install is stopped.